PPC & Paid Media Skills - Automations.app is a plugin in the Claude marketplace. Its maker is Automations.app, and it packages 12 agent skills for PPC (pay-per-click) and paid media work. The listing describes the skills as covering paid search, paid social, media buying, budget forecasting, campaign QA, creative testing, conversion measurement, attribution, and cross-channel optimization.